Opus-4-7 rejects `thinking.type.enabled`, according to the tau2-bench reference in the eval-audit-and-sweep skill of Anthropic's Picking the Right Model workshop. That rejection matters for a sweep that includes `claude-opus-4-7`, whose thinking-on cells use `{"type":"adaptive"}` and whose effort is set through `output_config`. One LiteLLM option translates into exactly the rejected setting, so the skill says not to use it for thinking or effort in this sweep: `reasoning_effort`.